An ungated channel in Claude Code is a prompt injection vector. A channel is an MCP server that pushes events into a Claude Code session, so when it performs no sender check, anyone able to reach its endpoint can place text in front of Claude. A channel that listens to a chat platform or to a public endpoint needs a real sender check before it emits anything. Channels are in research preview, and Team and Enterprise organizations must explicitly enable them.